# Decision guide: is it time to re-enable idle cleanup?

Idle cleanup in self-hosted Claude Managed Agents removes a session's `/workspace` files once the session has been idle for a set time. Operators turn it off before rolling back an upgrade. Work through these questions before putting the limit back.

**Which release is running?** If it is 0.17.x or earlier, stop here. On those releases cleanup can delete files that you still need, so it stays disabled until your next upgrade.

**Did the rollback include a database restore?** If so, count the time since the restore. Until a full period of your usual idle limit (7 days, for example) has gone by, cleanup has to stay off.

**Have you saved the files that matter?** The idle clock keeps running while cleanup is off. Every session that is already past the limit can lose its `/workspace` files within minutes of the limit being applied, so copy what you want to keep first.

With all three questions settled, restore the limit that you recorded before the rollback:

| Deployment | Setting | Where | How to apply |
| --- | --- | --- | --- |
| Kubernetes | `dispatcher.retentionDays` | The running release's sandbox values files | Run the sandbox chart's `helm upgrade` for each environment, from that release's archive |
| Docker Compose | `CMA_SANDBOX_WORKSPACE_KEEP` | The running release's `.env` | Run `docker compose up --build -d` in that release's Compose directory once no session is running |

On Docker Compose, an operator who added the `CMA_SANDBOX_WORKSPACE_KEEP` line only for the rollback deletes the line instead of setting a value.